A no-op round, in an eval hill-climb, is one where the setting being tuned never took effect. Claude-powered flows that spawn subagents are exposed to this: a parameter such as model, effort or prompt can silently fail to reach a subagent, and then every round spent on that parameter changes nothing. Two confirmations belong before the climb begins. First, the parameters being iterated on actually arrive at every subagent. Second, the traces capture the subagents' turns.